**Recognizing a vault deletion confirmation**

The string `"vault_deleted"` in a Claude API response marks a confirmation that a vault was deleted, and the `vlt_...` value next to it says which vault that was. The first is the constant value of the `type` field, and the second is the deleted vault's unique ID in the `vault_id` field. Both fields belong to `BetaManagedAgentsDeletedVault`, the object returned by the beta Delete a Vault endpoint at `DELETE /v1/vaults/{vault_id}`.